Some machines make every Claude Code session sign in through the Claude apps gateway, which Claude Code's messages call the Cloud gateway. Only a session that picks a cloud provider with a variable like `CLAUDE_CODE_USE_BEDROCK` is exempt. The requirement comes from administrator policy in the machine's managed settings, and either of two entries triggers it: `forceLoginMethod` with the value `"gateway"`, or a value for `forceLoginGatewayUrl`.